**Which field holds the streamed content in a Claude delta event?**

*Iterating events from the Claude API in Python. Is the new content always in `event.delta.text`?*

No, the field depends on the kind of delta. Incremental content comes in `content_block_delta` events, and `event.delta.type` tells you where to look. For a `"text_delta"`, read `event.delta.text`. For a `"thinking_delta"`, read `event.delta.thinking`. Check the type before touching either field:

```python
with client.messages.stream(
    model="claude-opus-5-6",
    max_tokens=64000,
    thinking={"type": "adaptive", "display": "summarized"},
    messages=[{"role": "user", "content": "Analyze this problem"}]
) as stream:
    for event in stream:
        if event.type == "content_block_delta":
            if event.delta.type == "thinking_delta":
                print(event.delta.thinking, end="", flush=True)
            elif event.delta.type == "text_delta":
                print(event.delta.text, end="", flush=True)
```

The example opts in to `"display": "summarized"` because thinking text on Claude Opus 5.6 is empty by default.